An administrator on a Mac is about to test his web servers for the Claude Desktop change that stops Claude's commands from connecting to servers with only older encryption. He plans to use the `openssl` that came with the laptop, while a teammate will test from Windows.

The HTTPS check for the notice "Claude may stop connecting to some older servers", in Claude for Government or Claude Desktop on third-party (3P), needs a Bash terminal with the right tool. Both should first run:

```bash
openssl version
```

The output must start with `OpenSSL` and show version 3 or later. On macOS, he has to install OpenSSL first, because the built-in `openssl` is LibreSSL, which can give wrong results. On Windows, his teammate uses Git Bash or Windows Subsystem for Linux (WSL). Both run the check from their users' network.